# Worked example: planning a kitchen with Claude

This walkthrough follows the Claude Academy use case "Turn inspiration into design plans." It is a 15-minute personal task in Claude, and its aim is a personalized, cost-effective renovation plan that balances investment.

**Input.** A homeowner uploads two JPEG files: a mood board screenshot and a product reference image. Uploaded inspiration images are the required context, and Pinterest boards, interior design screenshots, or photos of single elements would serve as well. Letting Claude search the web for style-matching retailers at various price points is optional.

**Output.** Claude identified the look as Modern Organic and returned a 4-sheet workbook that the homeowner can edit:

- **Style Guide:** hex color codes, a material hierarchy (60% foundational, 25% secondary, 15% accents), and distinctions from Scandinavian, Japanese, Modern Farmhouse, and Industrial styles.
- **Material Database:** 22 curated options.
- **Three Complete Packages:** Budget at $8,540, Mid-Range at $24,313, and Premium at $37,748.
- **Investment Strategy & ROI:** financial projections with formulas.

Those figures belong to this one example. In general, the spreadsheet consolidates style definitions, options by material category, price comparisons, and direct links.

**Follow-up.** Before ordering countertops, the homeowner turns to Research, the Claude feature suited to learning more about products and materials before committing. The prompt reads in part:

> Research the quartz countertop brands in my mid-range package. What do contractors say about installation issues? Are there common staining or etching complaints after a few years? Have any of these brands had quality problems or recalls?